A subtitle-polishing service started returning `401 authentication_error` for one film-festival partner, and the on-call engineer began hunting for a credentials bug. The cause was elsewhere: a colleague had just taken the partner's coordinator off the app's **Test users** list.

The service uses Linked billing, in beta on the Claude API, where linked organizations are charged by Anthropic for requests that an app bills to them. Removing a test user ends every connection to the app that the person approved. New requests that bill those organizations typically stop within about 10 seconds, refused with `user_profile_billing_not_authorized`. A request that carries an ended connection's access token can fail with `401 authentication_error` instead. Because either error can follow a removal, the engineer's alerts and handlers should account for both codes.